Switching one of a user profile's Google data controls on or off, or setting a different key or bucket for a region, is done in the Claude API with a POST request to this path:

```
POST /v1/user_profiles/{user_profile_id}/providers/google/data_controls
```

A caller only has to include what should change, because any control or region that the request leaves out keeps its current setting. Changing the bucket for one region, for example, does not alter the other regions. This operation belongs to the Providers group of the beta User Profiles API and is named "Update Google-Managed Data Controls".